**How many sample tickets before a brand-new category should be working in a Claude ticket router?**

Aim for 50–100. The criterion is called adaptation speed, and it describes how quickly Claude adjusts to new categories or to shifting ticket patterns.

Test it by introducing the new ticket types and measuring how long the model takes to reach satisfactory accuracy on them. More than 90 percent is an example of a satisfactory level. Say you add an "Integration and API" category: if accuracy on those tickets passes 90 percent after 70 samples, you've met the suggested goal. If it takes 300 samples, you've missed it.